The Sentry triage quickstart for Claude Managed Agents advises a permissions check after `ant apply` publishes a new agent version. In the Managed Agents Console, the four Sentry MCP tools should still be enabled with **always allow**, and the rest should remain disabled. A scheduled run has no one to answer an `always_ask` prompt. If a permission drifts back to the platform default, the session parks instead of writing the report.